A blanket row in the Claude API's List RBAC Role Permissions response is a permission whose `action` is `capability_access_all` or `capability_access_all_ga`. It stands for many product-feature entitlements at once: the first mode grants all of them except `inference_hooks_inspection`, and the second grants the subset of those for stable features. Code that enumerates a role's per-feature grants should treat such a row as granting every product-feature entitlement it covers, or it will under-report the role's effective access. The endpoint is beta and limited to Claude Enterprise organizations.